**Is a refusal an exception in the Anthropic C# SDK? My catch blocks for `AnthropicApiException` never see one, and the user just gets nothing useful.**

Look at the response object instead. When Claude declines a request, the response's `StopReason` is `"refusal"`, and the response includes a structured `StopDetails` object. That object has a `Category`, which classifies the refusal, and an `Explanation`.

```csharp
if (response.StopReason == "refusal" && response.StopDetails is { } details)
{
    Console.WriteLine($"Category: {details.Category?.Raw()}");
    Console.WriteLine($"Explanation: {details.Explanation}");
}
```

Nothing further happens on its own. Refusal fallbacks, which have another model serve a declined request, are opt-in, so a refused request without them simply stops. Your code has to either handle that response or opt in to a fallback.